A litigator whose days go to court filings installs a legal tool a colleague mentioned, then wonders on first run whether it suits her work at all.

The `cold-start-interview` skill of the `regulatory-legal` plugin (anthropics/claude-for-legal) answers that before asking anything else. It has Claude show a short preamble, 3-4 lines and nothing more, which begins: "`regulatory-legal` is for people who track regulatory developments, assess policy gaps, and manage compliance obligations."

For someone outside that area, the same line points to another command:

```
/legal-builder-hub:related-skills-surfacer
```

Since the litigator does none of the three listed activities, she can run that command instead of continuing. A user whose work matches reads on through the preamble, which offers a 2-minute quick setup or a 15-minute full one.